**The `env` object in the Claude Code Base Action's `settings`**

`env`, an object inside the `settings` input of the Claude Code Base Action, passes custom environment variables to Claude Code. The values it defines are available during the Claude Code session, and they can reference GitHub secrets. In the example below, `DATABASE_URL` is filled from the secret `STAGING_DB_URL` while the other variables are plain strings.

```yaml
- name: Deploy with custom environment
  uses: anthropics/claude-code-base-action@beta
  with:
    prompt: "Deploy the application to the staging environment"
    settings: |
      {
        "env": {
          "ENVIRONMENT": "staging",
          "API_BASE_URL": "https://api-staging.example.com",
          "DATABASE_URL": "${{ secrets.STAGING_DB_URL }}",
          "DEBUG": "true",
          "LOG_LEVEL": "debug"
        }
      }
    claude_args: '--allowedTools "Bash(git:*),Read,Glob,Grep"'
    anthropic_api_key: ${{ secrets.ANTHROPIC_API_KEY }}
```